**I'm pretty new to on-call and have been reading the sample threads in Anthropic's oncall-kit. Am I right that in INC-2009 a person notices the problem rather than an alert? What actually goes wrong?**

That's right. INC-2009, a fictional test fixture in the oncall-kit repository, depicts a silent continuous integration (CI) failure. Jordan Lee, an invented character, opens the thread with: "trunk build finished suspiciously fast — whole suites look skipped. no alert fired that I can see." The warning sign is a build that ended too quickly.

The equally fictional responder, Dan Kovac, names the root cause as "skip-filter over-match; third occurrence," meaning the filter for skipping tests matched more than it should have, and this had happened twice before. The fix is a revert, which Dan asks Jordan to carry out.